**Silent tool call failures in Claude for Desktop**

A silent tool call failure happens when Claude, running in Claude for Desktop, attempts to use a Model Context Protocol (MCP) server's tools and the calls fail. Three steps address it:

1. Check Claude's logs for errors. They are in `~/Library/Logs/Claude` on macOS and `~/.config/Claude/logs/` on Linux.
2. Verify that your server builds and runs without errors.
3. Try restarting Claude for Desktop, quitting it fully instead of only closing the window.